Developers who want to give Claude tools through the Claude API, or to learn the text edit tool and the web search tool, will find lessons for both on Claude Academy. The sequence addresses writing tool functions and schemas, handling message blocks, sending tool results, running multi-turn conversations with tools, using several tools, and fine-grained tool calling. These lessons form the module "Tool use with Claude" within the course "Building with the Claude API".